Before approving a Claude plugin for the finance team, a systems administrator wants the exact names of the tools that touch payments data, so she can record them in her review notes.

In Pine Labs Payments Assistant, which connects Claude to a Pine Labs merchant account, the payments-data tools are these nine:

```
get_order_details
search_transaction
get_settlement
get_payment_link
get_plans
get_subscriptions
get_presentation
get_merchant_success_rate
get_bin_details
```

The plugin's features include looking up orders and transactions, tracking settlements, monitoring payment links, reviewing subscription plans, subscriptions and subscription presentations, and checking the transaction success rate. She can also note that the plugin's listing describes its payments, settlement, subscription and reporting tools as read-only, meaning that they retrieve and explain data.